Choosing where an uploaded file appears in a Claude Managed Agents session comes with one format rule: the location is written as an absolute path, starting from the root, as in `/data.csv`. Relative paths don't satisfy the requirement. The location is set per file resource when the session is created, in the `mount_path` field. A TypeScript example:

```ts
const session = await client.beta.sessions.create({
  /* ... */
  resources: [{ type: 'file', file_id: uploaded.id, mount_path: '/data.csv' }],
})
```